**The "No provenance comments" rule in anthropic-sdk-python**

"No provenance comments" is a rule in the CLAUDE.md of anthropic-sdk-python, the repository of the official Python SDK for the Claude API. A provenance comment, in this sense, is one that marks code as hand-written or mentions Stainless. The rule has two parts: contributors don't add such a comment, and they remove one when it sits in a block that they are already editing.